`config` is the optional body parameter that holds an environment's configuration in the Claude API's beta Create Environment call (`POST /v1/environments`). Its `type` field selects one of two shapes. With `"cloud"`, the environment is an Anthropic Cloud environment, and the object may also carry `networking` (the network policy) and `packages` (what to install). With `"self_hosted"`, the environment is self-hosted and `type` is the object's only field.

```json
{"name": "python-data-analysis", "config": {"type": "cloud", "networking": {"type": "unrestricted"}}}
```

```json
{"name": "my-environment", "config": {"type": "self_hosted"}}
```